Description skills are the behaviors people use to shape what Claude gives them. Anthropic's AI Fluency Index found that these skills appear to grow organically and non-linearly with time and exposure. Users who have been around longer provide examples more often, set interaction style more deliberately and communicate tone expectations more clearly. For an organization with limited training time, simply exposing people to different types of Description that they can practice with Claude should prove fruitful.